Two different questions about Claude features on Google Cloud have two different places to look. For what one offering supports overall, read the feature support section belonging to it; Claude Models on Google Cloud (Anthropic managed) and Claude Models on Google Cloud (Google managed) each have their own. For which offerings support one specific feature, find that feature's page in the Features overview and read the part headed **Availability**.